**How to carry tool state from one beta Messages API request to the next**

The Messages API (`POST /v1/messages`) is stateless across turns, so the caller resends earlier turns in `messages`. Some parts of a beta response are meant to be returned exactly as received, and others report what happened.

1. **Look for an MCP tool listing.** A content block of `type: "mcp_tool_listing"` is the tool list that the server fetched from an MCP server during this response. `mcp_server_name` says which server it came from, and each entry of `tools` gives `name`, `input_schema` and an optional `description`.

2. **Resend that assistant message as it is.** Include the `mcp_tool_listing` block and edit nothing. Subsequent requests then use this listing in place of another query to the MCP server.

3. **Preserve compaction tool changes.** A `compaction` block is a summary that stands in for the messages it summarizes. Under the compact-2026-09-04 beta it can have a `tool_changes` array. An entry of `type: "tool_removal"` (`BetaResponseToolRemovalBlock`) records a tool that the compacted range withdrew, which may be a tool from the request's `tools`, an MCP tool or an MCP toolset. Return the entry unchanged along with its block:

```json
{
  "type": "tool_removal",
  "tool": {"type": "mcp_tool_reference", "name": "create_ticket", "server_name": "helpdesk"}
}
```

4. **Read `context_management` to see what was applied.** This top-level response field is a `BetaContextManagementResponse` or `null`, and it describes the context management strategies applied during the request. Its `applied_edits` list can contain `clear_tool_uses_20250919` and `clear_thinking_20251015` edits. Check for `null` before reading it.